**Failure handling in a Zoom integration that mixes REST calls and webhooks**

The Zoom plugin, a Claude plugin kept under `partner-built/zoom-plugin` in the anthropics/knowledge-work-plugins repository, includes a guide titled "Automatic Skill Chaining: REST API + Webhooks" among the references of its `general` skill. The guide covers workflows that need both synchronous REST API operations, such as creating a meeting, and asynchronous processing of events that Zoom delivers to a webhook endpoint. It sets four failure-handling minimums for these workflows, covering REST call failures, webhook ingestion, idempotency and reconciliation.

The first minimum concerns outbound calls. When a request to the Zoom REST API fails with `429` or a `5xx` status, the guide says to retry with jitter, meaning a randomized variation in the wait between attempts. A `4xx` business error is treated differently and should not be retried blindly.

Ingestion is the second. The webhook endpoint should always return `200` after the event has been durably enqueued or persisted locally, so the acknowledgment follows the step that stores the event.

Idempotency, the property that handling an event twice has the same effect as handling it once, is the third. The guide offers two deduplication keys: `event_id`, or a composite key made of `event`, `event_ts` and `meeting_uuid`.

Reconciliation completes the set. It addresses webhook events that were missed, and the guide's remedy is a periodic REST poll that repairs them. In this arrangement the REST side serves two purposes: it performs operations on request, and it corrects state that the event pipeline failed to update.